# Onboarding memo: how our calendar bots get their tools

Welcome to the team. Our three bots call Claude through the Messages API with the MCP connector, a beta feature for using tools on remote Model Context Protocol servers. They share one server, `google-calendar-mcp`, and differ only in the `mcp_toolset` that each sends in `tools`.

The sandbox bot sends the smallest valid toolset. `type` and `mcp_server_name` are the only required fields, and since `enabled` defaults to `true`, it receives every tool:

```json
{"type": "mcp_toolset", "mcp_server_name": "google-calendar-mcp"}
```

Our booking bot uses an allowlist. It turns the whole set off and names the two tools it needs, and anything not enabled in `configs` remains disabled:

```json
{
  "type": "mcp_toolset",
  "mcp_server_name": "google-calendar-mcp",
  "default_config": {"enabled": false},
  "configs": {
    "search_events": {"enabled": true},
    "create_event": {"enabled": true}
  }
}
```

For the team assistant, a person should confirm before destructive changes happen. Denylisting write or destructive tools is the recommended pattern for that case, and for read-only assistants as well. Tools stay on unless they are named:

```json
{
  "type": "mcp_toolset",
  "mcp_server_name": "google-calendar-mcp",
  "configs": {
    "delete_all_events": {"enabled": false},
    "share_calendar_publicly": {"enabled": false}
  }
}
```

One precedence order explains all three. A tool's own `configs` entry ranks highest, `default_config` is consulted next, and the system defaults (`enabled: true`, `defer_loading: false`) fill whatever is left. That is why `create_event` is on in the booking bot despite the disabled default, and why unlisted tools are on in the team assistant, which has no `default_config`.